Looking up one particular service account within a workspace in the Claude API calls for a GET request that includes both the workspace ID and the service account ID:

```
GET /v1/organizations/workspaces/{workspace_id}/service_accounts/{service_account_id}
```

Because Admin API keys are not accepted, the request has to use an OAuth access token with the `org:admin` scope, for example one from `ant auth login --scope org:admin`. The beta organization API names this endpoint Get Service Account Workspace Member.